**Q: My notebook for anthropics/claude-cookbooks needs one more library. I assume I just type it into pyproject.toml by hand?**

That is the one thing the repository tells you not to do. The Claude Cookbooks CLAUDE.md file says, "Never edit pyproject.toml directly." Dependencies are added through uv instead, using one of two commands:

```bash
uv add <package>
uv add --dev <package>
```

Replace `<package>` with the name of the library you need. The second form carries the `--dev` flag, and the rule against hand-editing pyproject.toml holds whichever form you use. The repository relies on uv elsewhere too: its Quick Start installs dependencies with `uv sync --all-extras`.